**`default_config.enabled` on an MCP toolset**

`default_config.enabled` set to `false` turns off the tools of a Model Context Protocol (MCP) server unless they are enabled explicitly. In Claude Managed Agents (beta), all tools that a server exposes are enabled by default. Listing tools in `configs` with `enabled: true` turns on the ones you want. This `mcp_toolset` entry enables two tools of the `github` server:

```json
{
  "type": "mcp_toolset",
  "mcp_server_name": "github",
  "default_config": { "enabled": false },
  "configs": [
    { "name": "get_issue", "enabled": true },
    { "name": "list_issues", "enabled": true }
  ]
}
```